The columns `instrument_serial_number` and `instrument_model` in a flattened ASM table record which instrument produced the data. Their values come from the aggregate document's `device-system-document`: the serial number column is filled from `device-identifier` and the model column from `model-number`. In a cell counting example, this ASM JSON fragment gives `VCB001` and `Vi-CELL BLU`:

```json
"device-system-document": {
  "device-identifier": "VCB001",
  "model-number": "Vi-CELL BLU"
}
```

The mapping is performed by `flatten_asm`, the Python function in the flattening guide of the bio-research plugin's instrument-data-to-allotrope skill (anthropics/knowledge-work-plugins).